Suppose you are iterating on code with Claude Code and reviewing the changes yourself, so a prompt for every edit only slows you down. The permission mode built for that lets Claude read files, edit them, and run everyday filesystem commands (`mkdir`, `touch`, `mv`, `cp`, and similar) on your computer with no approval step. Its name is `acceptEdits`.